Setting up corporate login for Claude models on Google Cloud, a consultant copied his client's full discovery address from the identity provider's admin page. He isn't sure whether to paste it whole or trim it.

In Claude Desktop on 3P with Google Cloud's Agent Platform (formerly Vertex AI), the `inferenceVertexWorkforceOidc` object (since version 1.10628.0) describes the identity provider for Workforce Identity sign-in. Its `issuer` attribute takes an HTTPS issuer with OIDC discovery. He enters the discovery URL without `/.well-known/openid-configuration`. For example, `https://idp.example.com/.well-known/openid-configuration` becomes `https://idp.example.com`. If the `issuer` value inside the discovery document ends with a slash, his entry ends with a slash too.

As an alternative, he can leave `issuer` unset and provide both `authorizationUrl` and `tokenUrl`, the HTTPS authorization and token endpoints, which the app uses together when no issuer is set.